Yesterday a sysadmin at an engineering firm corrected which address Microsoft Entra ID sends to Claude. Syncs have run since then, but the old addresses still show up, and he has started to doubt his edit.

The edit may be right. After a change to the Claude SCIM attribute mapping (the setting that decides which Entra attribute supplies a provisioned person's email), an incremental sync won't update emails. A full restart of the provisioning cycle is required:

1. In the Claude SCIM app under Enterprise applications, go to the Provisioning overview page.
2. Click Restart provisioning.
3. Wait for the sync to complete.
4. Verify in the provisioning logs that emails have updated to the correct format.

These steps apply to Claude Enterprise plans and Console organizations that use SCIM provisioning. Team plans don't have SCIM provisioning.